**Q: Am I right that all the guardrails on the agent's tool use in riv2025-long-horizon-coding-agent-demo live in one file?**

Yes, according to the repository's onboarding guide. The demo uses hook-based security: every Claude SDK tool call goes through `PreToolUse` and `PostToolUse` hooks, which run before and after the call and are defined in `src/security.py`. Bash commands pass through `bash_security_hook`, and file operations pass through `universal_path_security_hook`. The guide calls this "the single enforcement layer" and says that no other code path can bypass it.

The repository is archived and gets no security patches. Its README advises anyone adapting the code to review the IAM policies, the agent's command allowlist and the test-verification gates against their own threat model before deploying to an account that holds real workloads or data.